**Worked example: a sophomore investigates a UX Researcher role with Claude**

A UC Berkeley sophomore is building a career plan in the Claude app, and one target is a UX Researcher position at a travel platform. The student uses two Claude features in one planning session.

The session opens with Web Search, which lets Claude find current information online. The student confirms it is enabled; in the new Claude experience this check is unnecessary, since there is no toggle and Claude searches when it helps. Three short questions follow, each a kind of lookup that suits Web Search:

- *Target company details:* "What products does this travel platform offer?"
- *Recent industry events:* "What has happened lately in online travel?"
- *Skill-building programs:* "Which programs teach survey research?"

The answers give the student concrete items for a learning roadmap and a list of networking targets.

Next comes a larger question. The student opens the (+) menu in the chat bar, enables Research, and writes: "Analyze UX research work at travel platforms and the skills these employers look for."

Research responds with a thorough report that includes source citations. A citation shows where a claim came from, so the student can open the original material behind a statement before building a semester of projects around it. The student then asks Claude to update the skill gaps in the career plan using what the report found.